`claude_desktop_config.json` holds the MCP servers of the Claude Desktop chat app, and the Desktop app also loads them into local sessions of its Code tab, which is Claude Code inside Desktop. They sit alongside the servers defined in `~/.claude.json` and `.mcp.json`. A WSL session loads them too, unless that session lacks connectors, and there the servers run on Windows. In an SSH session, most of them start on the remote machine.